Three conditions stop a send in the Zoom plugin's chat example for the Zoom Video SDK for Web: a `ChatPrivilege.NoOne` privilege (error "Chat is disabled"), disabled file transfer, and a `file.size` above `maxFileSize` bytes. A permitted message goes to `send` when it has a receiver ID and to `sendToAll` when it has none. These checks live in `sendMessage` and `sendFile` of the example class `ChatManager`.

```javascript
if (!this.chatClient.isFileTransferEnabled()) {
  throw new Error('File transfer is disabled');
}
const settings = this.chatClient.getFileTransferSetting();
if (file.size > settings.maxFileSize) {
  throw new Error(`File too large. Max: ${settings.maxFileSize} bytes`);
}
```